Claude apps gateway, Anthropic's self-hosted gateway for Claude Code, connects to the organization's corporate identity provider (IdP). Developers sign in with that provider through `/login`. The gateway then enforces model access and managed settings according to IdP group. It also emits usage metrics in OpenTelemetry Protocol (OTLP) format to the observability stack that the organization runs.